Sofia is adding code to anthropic-sdk-typescript that tries a request again when it fails. Her first draft repeats on any error, waits a predictable amount each time, and lets the wait grow without limit. She wants to know what reviewers will expect.

Her code is a helper, the term that the repository's CLAUDE.md uses for hand-written public code built on the generated client. CLAUDE.md requires a retry loop in a helper to follow the client's own rules, and it lists three. HTTP statuses 408, 409, 429, and 5xx are retryable. Delays have jitter, meaning random variation in the wait. And delays are capped, so there is an upper limit on how long one can be.

Sofia revises the loop to treat 408, 409, 429, and 5xx as the retryable statuses, adds jitter to each delay, and puts a cap on it.